To run its own function after Claude picks a tool, an application has to learn which tool was chosen and with what arguments. Under strict tool use on the Claude API (`strict: true` on the tool), both sit in one content block. For a San Francisco weather question sent to `claude-opus-5-6`, the block's fields are:

```json
{"type": "tool_use", "name": "get_weather", "input": {"location": "San Francisco, CA"}}
```

`name` identifies the tool, and `input` has the arguments, schema-conforming if the response's stop reason is `tool_use`. In Python the path to them is `response.content[x].input`, where `x` is the position of the `tool_use` block.